**I've worked with mobile SDK wrappers for years and never trust names to stay put. I'd guess Zoom's Video SDK for Flutter can also change enum names between versions. True?**

True, according to the `zoom-video-sdk-flutter` skill in the partner-built Zoom plugin for Claude, hosted in anthropics/knowledge-work-plugins. It warns: "Feature support and enum names can drift by wrapper/native version." Either the Flutter wrapper version or the native SDK version can be behind a difference, and the drift affects which features are supported as well as naming. The skill includes two troubleshooting documents on this: Version Drift (`troubleshooting/version-drift.md`) and Deprecated and Contradictions (`troubleshooting/deprecated-and-contradictions.md`).